Priya is the only infrastructure engineer at a small logistics startup. Her team runs its containers on Kubernetes through the Ankra platform, and she wants Claude to work with that platform during her daily tasks.

The Claude marketplace lists a plugin for this, named Ankra. Its stated purpose is to "Build, ship and operate Kubernetes with Ankra." The plugin connects the hosted Ankra MCP server, and it does so through an included connector, also named Ankra, which connects to platform.ankra.app. Since the server is hosted, the link goes to Ankra's platform address.

To get it, Priya opens the listing at claude.com/marketplace/plugins/ankra and chooses "Add to Claude." Along with the connector, the plugin brings agent skills and slash commands for Kubernetes work on Ankra.